A developer who has built a public Model Context Protocol (MCP) server needs somewhere to describe it, and clients and aggregators need a way to find it. The MCP Registry, currently in preview, covers both needs: creators publish server metadata in one place, and a REST API lets MCP clients and aggregators look up which servers are available. It also handles namespace management using DNS verification and supplies standardized details on how each server is installed and configured.